The audit skill of the CLAUDE.md Management plugin, claude-md-improver, is triggered by a plain-language request. A user says "audit my CLAUDE.md files" or "check if my CLAUDE.md is up to date", and the skill starts. These two phrases are the ones given in the usage instructions of the plugin's Claude marketplace listing.